Whether a client-run tool succeeds, throws or produces an empty string, the Claude Managed Agents reference loop for TypeScript sends the session an answer. A thrown exception becomes text beginning `Tool failed:` with `is_error` set to `true`, and empty output becomes `"(no output)"`. The text travels in a `content` block, and `custom_tool_use_id` ties it to the ID of the `agent.custom_tool_use` event. In this beta API, the event that carries all of it is `user.custom_tool_result`.

```typescript
const event: Anthropic.Beta.Sessions.BetaManagedAgentsEventParams = {
  type: "user.custom_tool_result",
  custom_tool_use_id: call.id,
  content: [{ type: "text", text: text || "(no output)" }],
  is_error: isError
};
```